Board members of a community theater skim a weekly email, while the treasurer wants every rent and repair term of the building's sublease spelled out. The volunteer developer has been truncating one long summary to make the email version, which chops sentences in half.

With the Claude API, the style of a legal summary is steered by editing the prompt. Three things can be adjusted: how verbose it is, how much technical terminology it uses, and whether it views the document from a high level or a low one. The developer can send the same agreement to Claude Opus 5.6 twice, varying the instruction:

```text
Give a brief, high-level summary and avoid technical terminology.
```

```text
Give a detailed, low-level summary that keeps the legal terminology.
```

The first version goes in the email and the second to the treasurer.